A Claude in Chrome calendar-prep prompt, which has the extension review tomorrow's meetings in Google Calendar and Gmail, can be scheduled for every evening. You then start each morning with prep done. The schedule is a task in Claude Desktop that includes a line asking Claude to use Claude in Chrome and is set to require your computer. It runs only while the computer is awake with Claude Desktop and Chrome open.